**`ant messages create` with a YAML heredoc**

Feeding `ant messages create` a `<<'YAML'` heredoc sends a Messages API request from the command line. For structured outputs, where Claude's response follows a JSON schema, nest the schema under `output_config`, then `format`, then `schema`, and set `type: json_schema` on `format`.

```bash
ant messages create <<'YAML'
model: claude-opus-5-6
max_tokens: 1024
messages:
  - role: user
    content: Extract the contact from John Smith (john@example.com).
output_config:
  format:
    type: json_schema
    schema:
      type: object
      properties:
        name: {type: string}
        email: {type: string}
      required: [name, email]
      additionalProperties: false
YAML
```